**Q: I'm ticking boxes in the Visual Studio Installer for a Zoom Meeting SDK project. The CMake tools are mandatory, right?**

No, they are optional. The Meeting SDK Windows reference in the partner-built Zoom plugin for Claude, part of Anthropic's knowledge-work-plugins repository, marks C++ CMake tools as optional and meant for CMake projects. The two items that it does require in the Visual Studio Installer are "Desktop development with C++" and the Windows 10/11 SDK. If you configure your app through Visual Studio project properties, those two cover the workload list. Add the C++ CMake tools if you choose the reference's alternative route, which builds the app from a CMakeLists.txt file.